**Q: What does prompt chaining buy me when running Claude at volume? Benefit only, please.**

Fewer inconsistency errors. Prompt chaining means dividing a complex task into smaller subtasks and giving Claude one prompt per subtask. With every prompt limited to a single subtask, inconsistency errors go down across scaled workflows, meaning pipelines that repeat the same work over many inputs. Take a workflow that handles a large catalog of product listings by pulling out attributes, writing a description and assigning a category. Chained, it uses three narrow prompts in place of one broad prompt, and that one-subtask-per-prompt structure is what reduces the errors.